A coding-help chat that reaches its twentieth turn sends far more history than it did on its second, so the last cacheable block keeps moving later in the request. The Claude Messages API can follow that movement: on every request it caches everything through the final cacheable block and shifts the breakpoint forward as messages accumulate. This behavior, the best fit for growing multi-turn history, is called automatic caching and is switched on by placing `cache_control` at the request's top level.